**Q: I've written biobanking language before, and linkage is always the awkward part. How does the example in the FDA/NIH template from Anthropic's clinical-trial-protocol skill tie a sample to its donor's data without exposing who they are?**

Through a code-link. In the example text for Section 10.1.4 of `FDA-Clinical-Protocol-Template.md`, the repository receives a code-link that connects the biological specimens to each participant's phenotypic data while keeping the participant's identity blinded. The de-identified samples go to a Biosample Repository with the participant's approval and as approved by local Institutional Review Boards (IRBs). The example says they could be used to research the causes of the condition, its complications, and other conditions for which affected individuals are at increased risk, and to improve treatment.